**Q: Could someone walk me through what happens when Claude fixes a bug with the text editor tool? I'd like to see the order of calls.**

Take a Messages API conversation in which `claude-opus-5-6` has the text editor tool (`str_replace_based_edit_tool`) and a user reports a syntax error in `primes.py`. The model's first call is `view`, which requests the file:

```json
{"command": "view", "path": "primes.py"}
```

Your application returns the contents in a `tool_result` block. In this example, the `for` loop in `get_primes` lacks its closing colon. The model spots that and follows with `str_replace`, changing `for num in range(2, limit + 1)` to `for num in range(2, limit + 1):`:

```json
{
  "command": "str_replace",
  "path": "primes.py",
  "old_str": "    for num in range(2, limit + 1)",
  "new_str": "    for num in range(2, limit + 1):"
}
```

The application then applies the edit and reports the result.